**Typing a running tool result for Claude's beta call in TypeScript**

A result marked `status: "running"` keeps the same shape when an async tools program switches to `client.beta.messages.create` to use a beta feature, but its declared type changes to `Anthropic.Beta.BetaToolResultBlockParam`. Conversation messages are then typed `Anthropic.Beta.BetaMessageParam`, blocks in the response `Anthropic.Beta.BetaContentBlock`, and tool definitions `Anthropic.Beta.BetaToolUnion`. Programs on the Claude Messages API that use no beta feature can skip this change.

```typescript
const result: Anthropic.Beta.BetaToolResultBlockParam = {
  type: "tool_result",
  tool_use_id: callId,
  content: "Started the tests of api. They are still running.",
  status: "running",
};
```